**Entering contracted per-model rates in Claude Code**

When an organization pays its own price for a specific model, Claude Code needs that price in US dollars per million tokens, with each figure between 0 and 10000. Five rates describe a model: `input`, `output`, `cacheRead`, `cacheWrite5m`, and `cacheWrite1h`. Claude Code doesn't read them from your contract or the Claude Console, so an administrator writes them as an object under the model's ID. The map of those objects is the `overrides` field of `modelPricing`, a key honored only in managed settings on v2.1.242 or later. Before v2.1.334, a row must include `cacheWrite`.